Plan mode is a feature of Claude Code, Anthropic's agentic coding tool, that lets the user review Claude's strategy before it executes. Anthropic's "Claude Code: Foundations" webinar teaches plan mode as part of handing Claude Code a first task, alongside installing the CLI and running the agentic loop on a live bug.